The suffix `.deleted` on a Claude Managed Agents webhook type marks the one case where the usual fetch-on-receipt step is skipped. Seven types carry it, covering sessions, vaults, vault credentials, agents, deployments, environments and memory stores. No object remains to retrieve, so the event itself is final. In this Python SDK handler, `mark_gone` and `sync` are your own functions.

```python
event = client.beta.webhooks.unwrap(raw_body, headers=headers)
data = event.data
match data.type:
    case "session.deleted":
        mark_gone(data.session_id)  # nothing to fetch
    case "session.updated":
        sync(client.beta.sessions.retrieve(data.session_id))
```